**Q: Zoom Video SDK for Web: how do I tell a dropped connection that's retrying from one that failed?**

Listen for `connection-change`, which fires whenever the session's connection state changes, and read `state` in the payload. `Reconnecting` means the connection was lost and a reconnect is being attempted, while `Fail` means the connection failed. There are three other values: `Connecting` (attempting to connect), `Connected` (successfully connected to the session) and `Closed` (disconnected from the session). A `reason` string can accompany the state, but it is optional.

The events reference in the partner-built Zoom plugin for Claude gives this shape:

```typescript
client.on('connection-change', (payload: {
  state: 'Connected' | 'Connecting' | 'Reconnecting' | 'Closed' | 'Fail';
  reason?: string;
}) => {});
```